A record in the Claude Code Analytics API holds metrics for one combination of dimension values, not a full daily summary for one person. An actor, meaning a user or an API key, can have several records on the same day: one for each combination of `terminal_type`, `customer_type`, `subscription_type` and `is_remote`. Adding up all of an actor's records gives that actor's daily totals.